**Q: I thought every paid Claude plan got Apple Health in the iPhone app, but Claude shows me little or nothing when I ask about my fitness. What's wrong?**

Not every paid plan includes it. Health features in Claude for iOS are in beta, require a Pro, Max, or Ultra plan, and are limited to the US, so first verify your plan and that you are located in the US. Next, check that you granted Claude access to the relevant data types in **Settings > Health > Data Access & Devices > Claude**, because health data is shared type by type. To confirm which categories Claude can access, ask about one specific data type, such as "What patterns do you see in my step count throughout the week?"